An application built on `claude-sonnet-5-5` or `claude-sonnet-5-6` is using a model on the supported list for credited retries after a refusal. The same is true for `claude-opus-5`, `claude-opus-5-5` and `claude-opus-5-6`, for `claude-mythos-5-1` and `claude-mythos-5-2`, and for `claude-fable-5`, `claude-fable-5-1` and `claude-fable-5-2`. A credited retry goes to another model with the refusal's token and is billed at cache read prices. These ten are the listed models for fallback credit, a Claude Platform beta that needs the `fallback-credit-2026-07-01` header.